A research head at a family office has years of internal memos on the companies that her team follows. She wants one question to reach both those memos and the published record, and she is tired of checking ticker symbols before every search.

Bigdata.com in the Claude marketplace covers both needs. It lets users search their own private documents alongside its public corpus, the body of published financial content, and the private documents are cited the same way. A point drawn from one of her memos therefore carries a citation just as a point from a filing does. Bigdata.com also has entity resolution, which maps names and tickers automatically, with no lookups. She can refer to a company by its name or by its ticker without matching the two herself.